**The helper is complete, yet the notice remains**

Fatima maintains developer tooling at an online retailer. She compared her helper's output with the Claude Desktop policy line by line, found every limit present, and still sees the message that the organization's policy isn't fully applied. It shows up in SSH and WSL sessions too.

The Claude Desktop version is the thing to check. Versions earlier than 19.56994.0 report a replaced policy whenever a policy helper (`policyHelper`) supplies the Claude Code managed settings, including in sessions over SSH and in WSL. On those versions the message appears even when the helper returns every limit.

Fatima updates to Claude Desktop 19.56994.0 or later instead of editing the helper further. To confirm on a device, she has the user start a new session of each type that the `main.log` warning names, then checks `managed-config.txt` in a diagnostic report.